`demand-letters/`, `inbound/` and `oc-status/` are the three folders that sit beside `matters/` in `litigation-legal`, the Litigation Counsel Plugin of Anthropic's claude-for-legal repository. `demand-letters/[slug]/` holds an outbound demand as `intake.md`, `draft-v1.docx` and `checklist.md`. `inbound/[slug]/` holds an incoming demand, subpoena or regulator letter as `incoming.[ext]` and `triage.md`, plus `response-v1.docx` if there is a response. `oc-status/[YYYY-MM-DD]/` holds the weekly outside-counsel status drafts: `_summary.md` and one `[slug].md` email per matter.